An internal debugging dashboard, written in Java, displays extra fields from Claude API responses, and its author can't tell in advance whether a field holds a number, a boolean or null.

The Anthropic Java SDK represents such data as a `JsonValue`, and a visitor sorts it by type. Passing a `JsonValue.Visitor` to `accept(...)` lets each JSON type have its own method. Below, `value` is a `JsonValue`:

```java
String result = value.accept(new JsonValue.Visitor<>() {
    @Override
    public String visitNull() {
        return "It's null!";
    }

    @Override
    public String visitBoolean(boolean value) {
        return "It's a boolean!";
    }

    @Override
    public String visitNumber(Number value) {
        return "It's a number!";
    }
});
```

Other methods include `visitMissing`, `visitString`, `visitArray` and `visitObject`. Any method left unimplemented delegates to `visitDefault`, which throws by default. This visitor therefore throws on a string, unless the dashboard implements `visitString` or overrides `visitDefault`.